**A pairing conversation about `thinking` blocks**

*Two developers maintain a support assistant built on the Claude Messages API.*

**Ines:** Our code adds a tool to `tools` once a customer reaches the refund stage. Does that matter for thinking?

**Tomas:** It can. With preserved thinking, a `thinking` block stays valid only as long as everything ahead of it is untouched: the `system` prompt, the `tools`, and the earlier messages. Claude Code's `claude-api` skill finds and fixes those edits. We open the repository that builds our requests and type this:

```text
/claude-api preserved-thinking-migration
```

**Ines:** What if our integration isn't affected?

**Tomas:** Checking that is how step one of five, Scope, begins. After that it sends three test requests, to confirm that the API reports an edit made deliberately.

**Ines:** And how does it spot our refund change?

**Tomas:** The Find step captures a few of our own multi-turn sessions and diffs each request against the one before it. Every place where we edit the prefix gets listed. Measure then replays those sessions with `"drop_block"` and tells us which conversations lose `thinking` blocks, the turn where it happens, and the reason.

**Ines:** A replay that fires the refund tool would worry me.

**Tomas:** No tool runs. Each replay sets `tool_choice` to `none` and requests just a few output tokens.

**Ines:** So it's free?

**Tomas:** No. The test requests and the replays are real Messages API requests at the model's normal rates. The skill tells us the cost and waits for our approval before sending them.